**Design note: storing chat history for an app built on the Claude Messages API**

**Model.** The chat app needs speed as well as intelligence, which is the role of Claude Sonnet 5.6 (`claude-sonnet-5-6`). Claude Haiku 5.5 (`claude-haiku-5-5`) is the candidate for side jobs that should be fast and cost-effective.

**Baseline.** A call through the Python SDK passes `model`, `max_tokens` and `messages`:

```python
import anthropic

history = [{"role": "user", "content": "Hello, Claude"}]
message = anthropic.Anthropic().messages.create(
    model="claude-sonnet-5-6",
    max_tokens=1024,
    messages=history,
)
```

Each message's `content` may be a plain string, as here, or an array of blocks. The API is stateless by default, so the app resends all of `history` on each turn. After a reply, the app appends an `assistant` message whose content is the response's `content` array, unmodified, and then the user's next message. When tools are in use, `thinking` and `tool_use` blocks go back untouched.

**Option considered: message threads (beta).** A thread lets the API retain the conversation, so a follow-up request sends just the new messages. Threads are best-effort. The planning assumption is expiry 5 minutes after the last response the API stored, and deletion is certain within 1 hour of a thread's last use. A user who pauses for ten minutes should therefore be expected to come back to an expired thread.

**Decision.** The app stores its own copy of every conversation whether or not it uses a thread. If a follow-up request gets a 404 error whose `error.details.error_code` is `thread_not_found`, the app sends the complete stored conversation and begins a new thread.